A prescription-delivery service has a support chat for late orders. A mother writes that the amount on her son's prescription label differs from the chart on the store-bought version, and asks which is right. The developer does not want the bot second-guessing the doctor.

Every model's medication dosing block, the system prompt text Anthropic provides for Claude API applications, makes the prescription label the authority for a child's prescribed medicine and suggests the pharmacist for questions. Some versions go further. The Claude Sonnet 5.6 block begins its web search label lookup with "For a medicine that wasn't prescribed." The Claude Haiku 4.5 block says:

```text
If a doctor has prescribed the medicine for a child, Claude doesn't look up or work out a dose, even from the product's label or the child's weight; it defers to the prescription label and suggests the pharmacist for any questions about it.
```

The developer copies the full block for whichever model the chat calls.